**Q: Coming from stateless containers, I assume every new sandbox means an empty disk. Do I need to re-upload everything between turns in self-hosted Claude Managed Agents?**

You don't, on Kubernetes or Docker Compose. Storage belongs to the session: each session gets its own `/workspace` volume. The sandbox stops when the session goes idle, and the next sandbox for that session finds the same files where the last one left them.

The volume doesn't last forever. On Kubernetes it stays until the session ends or passes an idle limit that you set. Docker Compose follows its own removal schedule, which includes removing the volume of a session that's idle with no tool call waiting 7 days after its last turn.